Whether a `0`, an empty string or an empty struct reaches the Claude API from a Go program depends on which request field holds it. In the Anthropic Go SDK (`github.com/anthropics/anthropic-sdk-go/v2`), some zero values travel in the body or query and others are left out, according to each field's type and struct tag. The mechanism behind this is `omitzero`, whose semantics the SDK takes from `encoding/json` in Go 1.24+.

```go
anthropic.MessageNewParams{
	// MaxTokens unset: required primitive, sent as 0
	// Model unset: string enum tagged omitzero, left out
}
```